**An inherited instruction that no longer has its effect**

A system prompt written for Claude Fable 5.1 may contain "answer directly without deliberating," an instruction which that model usually follows. Anthropic's testing found that Claude Fable 5.2 kept thinking despite such a line whenever it ran at `medium` or a higher level. The line should come out of the prompt during migration. To reduce thinking on Claude Fable 5.2, change the request setting built for it and choose a lower value for the effort parameter.